A general counsel has just read a review of an ad campaign with several flagged claims. She does not want the tool to decide what happens next, but she does want her options laid out.

The marketing-claims-review skill, part of the product-legal plugin in Anthropic's claude-for-legal repository, ends its output with a next-steps decision tree. The tree follows the `## Outputs` section of the plugin's configuration file, `~/.claude/plugins/config/claude-for-legal/product-legal/CLAUDE.md`. It has five default branches:

- draft the X
- escalate
- get more facts
- watch and wait
- something else

These defaults are a starting point, not a lock-in. The skill tells Claude to customize the options to what the review just produced. The choice stays with her, and the skill states the division directly: "The tree is the output; the lawyer picks."